# Design note: the two shapes of a Claude Cowork plugin

A Claude Cowork plugin holds several skills along with the connectors and subagents they rely on, whereas a single skill is just one playbook. Plugins come in two shapes, and both are useful and common.

## Shape 1: an end-to-end process

This shape suits work with many sequential steps. The skill for each step goes into one package so that the whole process runs as one. A monthly-close plugin might hold three separate skills: pulling the actuals, building the variance table and drafting the board memo. Each is a step in the larger workflow, and anyone on the team who installs the plugin gets the entire process.

## Shape 2: a team's most-used skills

This shape suits a set of recurring jobs. The skills don't depend on each other; they are the ones the team reaches for most. A finance plugin might contain skills for variance analysis, financial modeling, investment-memo drafting and quarterly reports. A new teammate installs one thing and has the team's whole toolkit.

## Subagents inside a plugin

A plugin also carries the subagents its skills depend on. A subagent is a purpose-built helper that a skill spins up for one part of the work, which it handles in its own context, such as a drafting subagent for a drafting step or a research subagent for a research step.

## What both shapes share

In either case the package is built around workflows. "The monthly board cycle for the CFO's office", "equity research for our fund" and "renewal prep for our customer success team" are all plugins.